An integration engineer calling the API over raw HTTP wants to follow one helper agent's output as it works. He guessed the address from the Python method name, `client.beta.sessions.threads.events.stream`, and the server answers 404 every time.

In Claude Managed Agents, each thread of a multiagent session has its own stream, and its path has no `events` segment:

```
Correct: GET /v1/sessions/{session_id}/threads/{thread_id}/stream
Wrong:   GET /v1/sessions/{session_id}/threads/{thread_id}/events/stream
```

A 404 on the thread stream URL points to one of two things. Either the path is wrong, as it was here, or the request lacks the managed-agents beta header. The thread endpoints are beta-gated, so even the correct URL returns 404 without `managed-agents-2026-04-01`. He should fix the path first and then confirm the header is sent. The thread ID comes from the `session_thread_id` field of the `session.thread_created` event on the session-level stream.